# Lab: a Claude tutoring session that runs for hours

**Goal.** Write a TypeScript function for a study app whose sessions grow very long, and report failures clearly. The lab uses `claude-opus-5-6` with compaction, a Claude API beta available on Fable / Mythos 5/5.1/5.2, Opus 4.6+ and Sonnet 4.6+.

**Part 1: the conversation.** With compaction on, the server condenses earlier context automatically as it grows large and returns a `compaction` block. Your side of the arrangement is to send that block back later, which storing `response.content` accomplishes.

```typescript
import Anthropic from "@anthropic-ai/sdk";

const client = new Anthropic();
const messages: Anthropic.Beta.BetaMessageParam[] = [];

async function tutor(question: string): Promise<string> {
  messages.push({ role: "user", content: question });
  const response = await client.beta.messages.create({
    betas: ["compact-2026-01-12"],
    model: "claude-opus-5-6",
    max_tokens: 16000,
    messages,
    context_management: { edits: [{ type: "compact_20260112" }] },
  });
  messages.push({ role: "assistant", content: response.content });
  const textBlock = response.content.find(
    (b): b is Anthropic.Beta.BetaTextBlock => b.type === "text",
  );
  return textBlock?.text ?? "";
}
```

The type guard picks out the text block for display, and `?? ""` covers a response without one.

**Part 2: the failures.** Wrap a call and give each class its own message.

```typescript
try {
  console.log(await tutor("Explain photosynthesis"));
} catch (error) {
  if (error instanceof Anthropic.RateLimitError) {
    console.error("Rate limited - retry later");
  } else if (error instanceof Anthropic.AuthenticationError) {
    console.error("Invalid API key");
  } else if (error instanceof Anthropic.BadRequestError) {
    console.error("Bad request:", error.message);
  } else if (error instanceof Anthropic.APIError) {
    console.error(`API error ${error.status}:`, error.message);
  }
}
```

A `RateLimitError` calls for another attempt later, an `AuthenticationError` points to the key, and a `BadRequestError` is logged with its message so the request can be examined. All three extend `Anthropic.APIError`, so that class comes last, where its typed `status` field labels whichever API errors remain.